A bike-share company condenses riders' repair reports with Claude and stores each summary in a table that has a column named "request id". During review, a teammate asks whether the value saved there, taken from the reply object, really belongs in that column.

The Anthropic C# SDK has two separate properties here. `RequestID` holds the request id and belongs to the raw HTTP response, which a Claude API call returns when it is made through `WithRawResponse`. `ID` belongs to the `Message` that `Deserialize()` builds from that response. The column should be filled from `RequestID`.

```csharp
using var response = await client.WithRawResponse.Messages.Create(new MessageCreateParams
{
    Model = "claude-opus-5-6",
    MaxTokens = 1024,
    Messages = [new UserMessageParam { Content = "Summarize: chain slips, rear brake squeals." }],
});

Console.WriteLine(response.RequestID);   // on the raw response

Message message = await response.Deserialize();
Console.WriteLine(message.ID);           // on the Message
```